**Question:** I typed console.anthropic.com from memory after a long break and my browser jumped to platform.claude.com. Is that a legitimate Anthropic site, or should I be worried?

**Answer:** It's legitimate. On September 16, 2025, the Anthropic Console was renamed the Claude Console and received platform.claude.com as its new address. Anthropic announced a transition period in which the Console would be reachable at both URLs until January 12, 2026, after which console.anthropic.com would redirect automatically to platform.claude.com. The redirect took effect on January 12, 2026 as planned, and existing bookmarks and links continued to work through it. The jump you saw is that automatic redirect taking you to the Claude Console's new home.